**How to copy rate limit overrides from one Claude workspace to another**

Suppose a new workspace should have the same caps as an existing one in the same organization. Claude Platform's Rate Limits API can do this with Admin API credentials, except on Claude Platform on AWS, where setting workspace limits is unavailable.

**1. List the template without `include_inherited`.** The default workspace response contains only overrides, meaning values set on the workspace itself. A group absent from it inherits the organization's limit and needs no copying.

**2. Keep only settable types.** A `model_group` takes six standard types, plus two fast mode types where your organization's lists show them. A `web_search` group takes only `tool_uses_per_second`, and a `batch` group takes only `requests_per_minute`. List endpoints can also return types such as `enqueued_batch_requests` that cause a 400 error when sent. Since the whole request is validated first, one such entry blocks every valid entry beside it.

```python
client = anthropic.Anthropic()

SETTABLE = {
    "model_group": {
        "requests_per_minute", "input_tokens_per_minute",
        "output_tokens_per_minute", "input_tokens_per_minute_cache_aware",
        "tokens_per_minute", "tokens_per_day", "fast_itpmca", "fast_otpm",
    },
    "web_search": {"tool_uses_per_second"},
    "batch": {"requests_per_minute"},
}

def copy_overrides(template_id, target_id):
    for entry in client.organization.workspaces.rate_limits.list(template_id):
        allowed = SETTABLE.get(entry.group.type, set())
        limits = [
            {"type": limit.type, "value": limit.value}
            for limit in entry.limits
            if limit.type in allowed
        ]
        if limits:
            client.organization.workspaces.rate_limits.update(
                entry.rate_limit_id, workspace_id=target_id, limits=limits
            )
```

**3. Clear leftovers.** This Python function leaves the target's other overrides alone. Send `None` as the value to remove one. Any settable type can be cleared on any of the three group types.

**4. Verify.** Valid entries are applied one at a time, so an error midway leaves earlier ones applied. List both workspaces with `include_inherited=True` to compare full limits; a list right after a change may not show it yet.